# Three Hosts Compared: Enabling SharedArrayBuffer for the Zoom Meeting SDK Web

SharedArrayBuffer is a web API for shared memory in JavaScript, and Zoom uses it for features such as 720p video sending and virtual backgrounds. It requires cross-origin isolation, which a page normally gets from two HTTP headers: `Cross-Origin-Opener-Policy` (COOP) and `Cross-Origin-Embedder-Policy` (COEP). The SharedArrayBuffer guide in the partner-built Zoom plugin, in the anthropics/knowledge-work-plugins repository, covers many hosts. Three of them show the range of approaches.

| Host | Mechanism | Where the change goes |
|---|---|---|
| Apache | Header directives | `.htaccess` |
| Express.js | Middleware | Application code |
| GitHub Pages | Service worker | Repository root and HTML |

Apache sets the headers through configuration, wrapped in a `mod_headers.c` block:

```apache
<IfModule mod_headers.c>
    Header set Cross-Origin-Opener-Policy "same-origin"
    Header set Cross-Origin-Embedder-Policy "require-corp"
</IfModule>
```

Express.js sends the same two values from a middleware function:

```javascript
app.use((req, res, next) => {
  res.setHeader('Cross-Origin-Opener-Policy', 'same-origin');
  res.setHeader('Cross-Origin-Embedder-Policy', 'require-corp');
  next();
});
```

GitHub Pages differs from both, because it doesn't support custom headers. The guide uses the Service Worker method there: download `coi-serviceworker.js` from gzuidhof/coi-serviceworker on GitHub, put it in the repository root, and load it in the HTML ahead of other scripts.

```html
<script src="coi-serviceworker.js"></script>
```

Whichever host is used, the result can be checked in the browser console. The first line below reports whether SharedArrayBuffer is available, and the second reports whether the page is cross-origin isolated.

```javascript
console.log('SharedArrayBuffer:', typeof SharedArrayBuffer === 'function');
console.log('Cross-Origin Isolated:', window.crossOriginIsolated);
```